**Moving our US-pinned Claude Managed Agents agent from `claude-opus-5-5` to `claude-opus-5-6`. If I send only the new `id`, do the other model settings carry over?**

They don't. A `model` value in an update replaces the whole stored model object, so any model field you omit is dropped. Sending no `inference_geo` clears the US pin. `effort` is the single exception, with a condition: an omitted `effort` keeps its stored level only when the model `id` stays the same. Because you're changing the `id`, it resets to the new model's default. Restate what you want to keep, as in this Python call, which assumes you ran at `high`:

```python
client.beta.agents.update(
    agent.id,
    version=agent.version,
    model={"id": "claude-opus-5-6", "inference_geo": "us", "effort": "high"},
)
```

Claude Managed Agents is in beta.